# Worked Example: Locating Standard Elements on a 16:9 Slide

**Task.** Translate the typical element positions listed in the pitch-deck skill's PowerPoint XML reference (Pitch Agent plugin, anthropics/financial-services GitHub repository) into inches, and see where each falls on the slide.

**Given.** PowerPoint's OOXML format states coordinates in units called EMUs. According to the reference, an inch contains 914400 EMUs and a centimeter contains 360000. It gives the common 16:9 slide a width of 12192000 EMUs, or 13.333 inches, and a height of 6858000 EMUs, or 7.5 inches.

**Step 1: divide each coordinate by 914400.** The EMU columns are the reference's values, and the inch columns are calculated and rounded.

| Element | X (EMUs) | Y (EMUs) | X (in) | Y (in) |
|---|---|---|---|---|
| Logo (top-right) | 10800000 | 200000 | 11.81 | 0.22 |
| Title | 342583 | 286603 | 0.37 | 0.31 |
| Subtitle | 402591 | 1767390 | 0.44 | 1.93 |
| Footer | 342583 | 6435334 | 0.37 | 7.04 |

**Step 2: compare with the slide's limits.** Subtracting the logo's X from the slide width gives 12192000 − 10800000 = 1392000 EMUs, about 1.52 inches. Subtracting the footer's Y from the slide height gives 6858000 − 6435334 = 422666 EMUs, about 0.46 inches.

**Step 3: switch to metric.** Dividing by 360000 converts to centimeters instead. The logo's X of 10800000 works out to exactly 30 cm.

**Result.** Title and footer share one X value, 342583, while the subtitle's X is 60008 EMUs larger. The reference labels all four positions as typical.